**Q: If Spotify's gains from AI tooling were so large, I assume it stopped bothering to refine its ROI measurement?**

The opposite happened, according to Niklas Gustavsson, Spotify's Chief Architect and VP of Engineering. In his Office Hours interview with Anthropic's Boris Cherny, he said the discussion about return on investment (ROI) was initially fairly easy, because Spotify could see such large improvements. The bar then moved. As maturity grew and costs improved, he said, expectations for the precision of those ROI estimates were going up as well. Gustavsson gave that as the reason Spotify was trying to improve how it does this type of measurement.